A hobbyist manages a home media server with Claude Code. The drives hold years of family videos, and she wants commands that erase folders, overwrite disks or reformat them refused outright, not merely flagged.

The README of hookify, a plugin in Anthropic's claude-plugins-official repository, gives an example rule for this called `block-destructive-ops`:

```markdown
---
name: block-destructive-ops
enabled: true
event: bash
pattern: rm\s+-rf|dd\s+if=|mkfs|format
action: block
---

🛑 **Destructive operation detected!**

This command can cause data loss. Operation blocked for safety.
Please verify the exact path and use a safer approach.
```

`event: bash` applies the rule to Bash tool commands. The regex uses `|` as OR, so `rm -rf`, `dd if=`, `mkfs` or `format` each trigger it. Because the action is `block`, Claude is not allowed to execute matching commands. She saves the rule as a `.local.md` file in her project's `.claude/` directory.